**Spotting test traffic and new products at an Inference hooks endpoint**

A request labeled `config-test` comes from a connection test or from an automatic circuit-breaker recovery check. Product traffic commonly carries `claude-ai`, `claude-code`, or `cowork` in the same place. Modeling that label as a fixed enum is a mistake for an Inference hooks verdict server (Claude Enterprise only): unlisted strings can show up, and rejecting a request over one is not allowed. The label is `source.application`:

```json
"source": { "application": "claude-ai", "client": "web" }
```